Maintenance of a city library's reading-recommendation bot has just passed to a new developer. One Claude model name is hard-coded throughout the project, nobody has touched it in a long while, and she wonders whether it will keep working indefinitely. The bot runs on Claude Platform on AWS, where Anthropic operates Claude and AWS supplies authentication, access control, and billing integration.

She shouldn't treat that model as permanent. As safer and more capable models launch, Anthropic regularly retires older ones. Anthropic publishes all API deprecations, together with recommended replacements, at https://platform.claude.com/docs/en/about-claude/model-deprecations.

Her next step is to look for the bot's model on that list. If it appears, the recommended replacement tells her what to test and switch to. Moving the model name into a single configuration value makes the change easier, and rechecking the list periodically catches later retirements.